If Claude Code is validating your manifest with the wrong set of checks, rename the file. A file intended as a marketplace should be called `marketplace.json`, and one that describes a single plugin should be called `plugin.json`; `claude plugin validate` then follows the name. Placing a differently named file inside a `.claude-plugin` directory won't get it marketplace checks, because the command handles every other file there as a plugin manifest.